# A call ledger for async tools, explained column by column

A client that serves custom tools for Claude Managed Agents (beta, header `managed-agents-2026-04-01`) needs durable memory once async tools are on. With that setting, the agent keeps working while its tool calls run. The table below is an application's own schema, kept in storage that outlives the client.

```sql
CREATE TABLE tool_calls (
  call_id        TEXT PRIMARY KEY,
  started_at     TIMESTAMP,
  our_result     TEXT,
  sent_at        TIMESTAMP,
  result_seen_at TIMESTAMP
);
```

**`call_id`** is the key because position on the stream proves nothing. Other events can come between a call and its result, so the client pairs them by ID.

**`started_at`** is written before the tool starts. Several idle events can list one call, so the client starts work from the call's own event, such as `agent.custom_tool_use`, and skips any ID that already has a row.

**`our_result`** is saved before it's sent. After a reconnect, the client goes through the earlier events instead of skipping them. Calls that the agent made while the client was away have no row yet, and they still need answers.

**`sent_at` and `result_seen_at`** are separate because a `user.custom_tool_result` event has three possible authors: the client, the server when it closes a call, or a script. If the result shows up before the client has sent its own, someone else wrote it. If it shows up later, the call ID can't tell you who the author was, so the ledger records no author in that case.

One `result_seen_at` column is enough, since a call has at most one result event on the stream of the thread that made it.